**Q: One step in our project breaks unless another one runs first. I assume that belongs under Gotchas in the claude-md-improver CLAUDE.md templates?**

That's the right place. The claude-md-improver skill is part of the claude-md-management plugin in Anthropic's claude-plugins-official repository, and its templates define the Gotchas section of a CLAUDE.md file as the home for non-obvious patterns, quirks and warnings. The template offers three kinds of entry: a non-obvious thing that causes issues, an ordering dependency or prerequisite, and a common mistake to avoid. Your case is the second kind.

```markdown
## Gotchas

- <non-obvious thing that causes issues>
- <ordering dependency or prerequisite>
- <common mistake to avoid>
```

Both project-root templates in the skill's `templates.md` reference, the minimal and the comprehensive, include a Gotchas section.